The team behind a travel booking assistant rewords one tool description and sees that the next Claude Messages API request no longer reuses its stored system prompt, even though nobody touched that prompt.

The explanation is the order in which Claude prompt caching builds prefixes. A prefix is the beginning of a prompt, up to a block marked with `cache_control`. It is assembled from `tools` first, then `system`, then `messages`. These three form a hierarchy, and each level is built on top of the levels before it.

A cache entry ending at a `system` block therefore covers the tool definitions too, and an entry ending inside `messages` covers both the tools and the system prompt. Because the entry's hash is cumulative, the edited tool description changed the hash for the later system block. The travel team should keep tool definitions identical across requests that are meant to share a cached system prompt.